**Q: A refused request got answered by a fallback model. Which model gets the next message?**

Send it to the model that answered. In the Claude API, a fallback is a second model taking over a request that the first model declined, and the later turns of that conversation should stay with the second model.

Say you requested Claude Opus 5.5, it refused, and `claude-opus-5` produced the reply. The follow-up turns belong on `claude-opus-5`, and they shouldn't bounce back to Claude Opus 5.5. Server-side fallback arranges this through sticky routing, and client-side fallback arranges it through its fallback state. If you wrote the retry yourself, your code has to keep using the model that answered.